Over a weekend, a hobbyist programmer wrote a small server for his home recipe catalog using MCP, the open standard. It runs on his own laptop, and he would like to try it with a Claude app without hosting it anywhere else first.

A server running on his own machine is a local MCP server, and Claude Desktop can be used with local MCP servers. That makes Claude Desktop the app to pick. If it is not on his laptop yet, the Claude Help Center article "Install Claude Desktop" covers installation. His next read is "Getting Started with Local MCP Servers on Claude Desktop", which appears in the Claude Desktop collection under the Desktop extensions heading.